The helper `take_finished` accepts a number of seconds and returns final results for background tool calls in Anthropic's Python async tool loop example for the Claude Messages API. It blocks until one future in the `running` dict completes or the timeout passes. Each future that is done then yields a `tool_result` and is dropped from `running` and `packages`. Futures that aren't done are skipped and keep running.

```python
futures.wait(running.values(), timeout=seconds, return_when=futures.FIRST_COMPLETED)
for tool_use_id, future in list(running.items()):
    if not future.done():
        continue
    del running[tool_use_id]
    package = packages.pop(tool_use_id)
```